The bill for a data engineer's AI coding work has climbed, and he cannot tell which part of his usage is responsible. He works across several projects, uses more than one model, and sometimes lets sessions run for a very long time.

The token-doctor skill in the AI Adoption plugin, listed in the Claude marketplace, diagnoses where a user's Claude Code and Cowork spend goes. According to the listing, it examines six things in the user's Claude history:

- length distribution
- marathon share
- sub-agent fan-out
- model mix
- cache rebuilds
- per-project health

These measures line up with the engineer's suspicions. Length distribution and marathon share bear on his long sessions, model mix bears on his use of several models, and per-project health lets him look at each project separately. token-doctor presents its findings as a doctor-style terminal report.